After a calm holiday week, a database administrator finishing her rotation has no outages to report and wonders what should go under that heading. According to the handoff report template of the `oncall-handoff` skill in the claude-tag-oncall plugin, nothing goes there, because the heading itself is removed. The writing rule is to drop empty sections and never to write "None" or "N/A". The template has five sections: TL;DR, Open items, Incidents, Alerts and pages, and Notes for next oncall. It expects fewer than five on a quiet window. Its instructions are to copy the headings, follow the guidance under each, then delete that guidance along with any section that would be empty. Her week's report therefore has no Incidents heading at all, unless her team's own process defines a different template.